**How does srt stop a sandboxed process on Linux from opening Unix sockets?**

Anthropic Sandbox Runtime (srt), a tool that restricts processes at the OS level without a container, does this with seccomp BPF (Berkeley Packet Filter). The filter works at the syscall level. It intercepts the `socket()` syscall, and when the call tries to create an `AF_UNIX` socket, which is a Unix domain socket, it returns `EPERM`. Sandboxed code therefore cannot create new Unix domain sockets for local inter-process communication (IPC) unless that has been explicitly allowed. The srt README presents the filter as an additional layer of security for the Linux sandbox.